**Q: Who's responsible for isolating a local MCP server? And how do I run one with fewer privileges?**

Isolation around a local Model Context Protocol (MCP) server falls to the host application and to whoever operates the machine. The protocol and the MCP SDKs do not provide it, and the stdio transport that most local servers use is not a sandbox.

Your real security decisions therefore happen before launch, and there are two of them. Provenance is what you install, and isolation is how you run it. To run a server at reduced privilege, you enforce that boundary yourself by putting the server in a container, a sandbox or a VM.